An abbreviation that an agent invented halfway through a task means nothing to the person reading its handoff. Anthropic's suggested wording for Claude Fable 5.2 addresses this and the choice between prose and bullets:

```text
Do not use a term or abbreviation that you made up during the work.
Use a paragraph of flowing prose where ideas connect, and keep bullets for lists of separate items.
```

Those two sentences are excerpts from the "Communicating clearly" system prompt block. It also requests plain words, full sentences, and writing mostly in ASD-STE100 Simplified Technical English, meaning short, active, single-idea sentences with consistent vocabulary.